**Context-aware prompts in MCP**

A Model Context Protocol (MCP) prompt, which is a reusable template supplied by a server, can be context-aware. That means it can refer to the resources and tools that are available. Resources are read-only data sources used as context, and tools are functions that the model calls and the server runs. By referencing both, a single prompt can describe a comprehensive workflow that the user starts with one explicit invocation.